**I poll the Google-managed data controls and diff on `updated_at`. Will that catch every change?**

Not every one. On the Claude API's beta Google-managed data controls object (a user profile's key and bucket settings for Claude on Google Cloud's Agent Platform), `updated_at` is an RFC 3339 timestamp, such as `2026-08-30T09:14:03Z`, marking when an update last changed a control or when a region's status last changed. Three kinds of change leave it untouched: a region starting or ceasing to read `suspended`, a change to `last_checked_at` by itself, and the removal of a retired key or bucket entry. To detect suspensions or retired entries disappearing, compare those fields directly instead of relying on the timestamp.